# Design note: error codes and stop reasons in a C# client for the Claude API

**Scope.** Our wrapper around the Anthropic C# SDK handles two kinds of outcome separately. An error code describes a request that failed. A stop reason, with its stop details, describes why a response ended. This note lists what the December 2026 releases require of each path.

**Error codes to recognize.**

| Code | SDK version |
|---|---|
| `mcp_server_name_invalid` | 13.21.0 (2026-12-14) |
| `organization_mcp_servers_disabled` | 13.23.0 (2026-12-18) |
| `organization_media_urls_disabled` | 13.23.0 |
| `schema_compilation_rate_limit_exceeded` | 13.23.0 |
| `cmek_not_approved` (message creation) | 13.24.0 (2026-12-21) |

**Relocated error types.** Our beta plugin calls refer to the error and details types for `plugin_name_taken`, `registration_pending`, `scan_failed`, `scan_pending`, `skill_name_taken` and `unsupported_charset`. In 13.21.0 these dropped the Beta prefix and moved out of the beta namespace, so our references need the new names. That release also replaced nested plugin types with shared named ones and respelled gitlab, cli and sha names to suit each language's form of GitLab, CLI and SHA.

**Stop reasons.** The `schema_enforcement_failed` stop reason came in 13.24.0, together with the `claude-opus-5-6` and `claude-sonnet-5-6` models and thinking titles (beta). It joined the beta `stop_details` types in 13.25.0 (2026-12-22).

**Decision.** We target 13.25.0. There, `StopDetails` on a beta message returns the `BetaStopDetails` union, a value of one of several types, so the wrapper tests the type before reading refusal fields. Each internal library that reads that property is rebuilt, because one compiled against an older version throws `MissingMethodException`.